**Q: Claude Science made an animation of my simulation. How do I jump to the middle?**

Drag the slider. An animation from Claude Science in Claude has a slider that you can move to a point in time, which takes you straight to the moment you want to examine. You can also play the animation to watch the data change, and pause it whenever something interesting appears.

These controls belong to the interactive viewer, the panel where you explore a result beside your chat, so open the chat on a computer and select the animation in Claude's answer. Animations aren't offered inside the new version of projects (beta), where you would need a chat outside the project.